### `aws sts get-caller-identity` as a test for Bedrock wizard timeouts

Running `aws sts get-caller-identity` tells you whether a timeout in Claude Code's Bedrock setup wizard originates outside Claude Code. Use the same shell:

```bash
aws sts get-caller-identity
```

If this command hangs too, the stall lies in your network, your proxy, or the credential helper in your AWS profile, and that problem needs fixing first. Also finish any interactive sign-in before you open the wizard, for example:

```bash
aws sso login --profile myprofile
```